Someone deciding where an instruction for Claude Code belongs can start from what kind of instruction it is, following Anthropic's mapping. A global change calls for an output style or a system-prompt append. Deterministic automation points to a hook, and work to be delegated points to a subagent. A procedure meant for reuse becomes a skill, a hard constraint becomes a rule, and project context that should always be present goes in a CLAUDE.md file.